A tutoring platform sends identical settings on every Messages API request and uses prompt caching, yet it sees a cache miss right after a teacher publishes updated grading instructions.

The grading instructions are a custom Agent Skill, an uploaded folder of instructions, scripts and resources. Claude receives each Skill's name and description in the system prompt, so the description sits in the cached prefix. The platform references the Skill with `"version": "latest"`, and under that setting a newly published version can invalidate the cached prefix if it changes the description.

Pinning the custom Skill to one version helps caching on the Claude API, since new publications no longer affect these requests. The Python `container` value looks like this:

```python
container = {
    "skills": [
        {
            "type": "custom",
            "skill_id": "skill_01AbCdEfGhIjKlMnOpQrStUv",
            "version": "skver_01AbCdEfGhIjKlMnOpQrStUv",
        }
    ]
}
```